A QA engineer wants his Claude Code mod to provide a review agent, and he registers it from a hook that can still be running when the mod reloads. The call then fails with `$.agent.register refused`, because it comes from the old copy of the mod's hooks module, which is no longer loaded. His workaround has been restarting the whole session. The better place for the call is the mod's `session.start` hook. A reload loads a fresh copy of the hooks module, and `session.start` runs again in every fresh copy. Calling `$.agent.register` there means the registration comes from the copy that stays loaded, so Claude Code has no unloaded module to refuse.